# Troubleshooting: the local GitHub connector in Claude Desktop on third-party inference

These checks cover a `managedMcpServers` entry with `server` set to `github`, which runs the bundled github-mcp-server on the device.

**The entry doesn't load on some devices.** Look for `clientId`. Omitting it, so that users connect with their GitHub CLI sign-in, works only in Claude Desktop 20.10192.0 or later. Earlier versions don't load such an entry, so update the devices first or supply a client ID.

**Sign-in through the OAuth app fails.** Open the app's settings page in GitHub and confirm that **Enable Device Flow** was selected and saved. A missing client secret is not the cause, because the device flow uses none. The **Authorization callback URL** can be any valid URL, since no redirect occurs.

**Users of a GitHub App lack access.** A GitHub App's client ID can go in `clientId`, but the app must be installed where users need access. Editing `scope` has no effect, because permissions come from the app registration.

**The `host` value may be wrong.** Leave it unset for github.com. Otherwise it holds an HTTPS base URL, such as `https://github.example.com` for GitHub Enterprise Server or `https://<tenant>.ghe.com` for a GitHub Enterprise Cloud tenant. An address with a port requires `clientId`.

**The device can't reach GitHub.** In addition to the base egress hosts, allow outbound HTTPS according to where GitHub is hosted:

| Deployment | Hosts |
| - | - |
| github.com | `github.com` (sign-in), `api.github.com` (API calls) |
| GitHub Enterprise Server | The instance's own host |
| Tenant on `ghe.com` | `<tenant>.ghe.com`, `api.<tenant>.ghe.com` |

No Anthropic host has to be reachable for GitHub data.